**Investigating a metric with Claude in Chrome**

Claude in Chrome accepts follow-up prompts after it has compiled a metrics summary, so the user can have it investigate a number that looks off before the report is shared. An example request reads: "The onboarding conversion dropped from 78% last week. Can you go into Mixpanel and show me where in the flow people are dropping off?" Claude then works in Mixpanel to supply more detail. The extension is available to all paid plan users.